**First use of `anthropic-user-profile-id` for a `passthrough` customer**

`anthropic-user-profile-id` is the Claude API header that attributes a request to an end customer's user profile. Adding it for the first time with a `passthrough` ID (a company buying API access from you) counts as an ID switch for any of that customer's conversations already underway. Three effects can follow:

* The API can drop earlier thinking blocks.
* Token counts can omit those blocks.
* Continuing a message thread returns `404`.

These are expected, and the ID should still be sent.